**MCP Registry: preview status**

The MCP Registry, the service to which Model Context Protocol (MCP) servers are published with the `mcp-publisher` tool, is currently in preview. It has not yet reached general availability, and until it does, breaking changes or data resets may occur. Anyone who runs into a problem while using it is asked to report the issue on GitHub at https://github.com/modelcontextprotocol/registry/issues.